One session's container needs one session's credential, and self-hosted Claude Managed Agents environments provide exactly that. Starting with Go SDK 1.72.0, TypeScript SDK 0.125.0, Python SDK 1.5.0 and `ant` CLI 1.32.0, the worker process in a per-session container can do its job holding only the per-session secret, delivered as `ANTHROPIC_WORK_SECRET`. The variable to leave out of the container's environment is `ANTHROPIC_ENVIRONMENT_KEY`: whoever holds it can reach all sessions in the environment, including those served by other containers.